A tool that collects Safety Cases on Claude Platform on AWS does not have to query each region in turn. Cases from all regions come back from whichever regional base URL it calls. When adapting code written for `https://api.anthropic.com`, swap in one such base URL, authenticate with your AWS credentials, and feel free to omit `anthropic-workspace-id`, a header that the beta Safety Cases API does not require there.